**Before and after: repairing cache markers in an invoice-entry agent**

An agent on the Claude API types invoice data into a desktop accounting program with the computer use tool. It also has the bash tool, the text editor tool and several custom lookup tools, and it uses prompt caching, which reuses an unchanged request prefix. A cache breakpoint is set with this marker:

```json
"cache_control": { "type": "ephemeral" }
```

**Before.** The marker sat inside the `configs` entry of one computer use member. The custom lookup tools were inserted into the `tools` array whenever they seemed useful, and the app stripped all screenshots from some requests.

**After, change 1.** The marker moved to the computer use toolset entry itself. A member's `configs` entry does not accept it, because the members of the toolset load as a single definition, and the breakpoint lands after that definition. The browser use toolset follows the identical rule.

**After, change 2.** Requests stopped alternating between having images and having none. Screenshot presence is the second thing a computer use developer must account for, since it affects the messages cache.

**After, change 3.** The lookup tools were deferred with `defer_loading` and are now found through the tool search tool. A tool discovered this way loads as a `tool_reference` block, so the cached prefix is preserved.

**Left alone.** Bash and the text editor needed no edits. As standard client tools, they have no special caching interaction.

One caution applies to markers on member `tool_use` or `tool_result` blocks within a batch action. Several of them act as one breakpoint at the end of the batch, yet each counts toward the four-breakpoint limit, so use at most one per turn.